Haiku support for programmatic tool calling comes down to Claude Haiku 5.5. Programmatic tool calling lets Claude invoke your tools from code in a code execution container, through the Messages API. Claude Haiku 5.5 is listed for the Claude API, Claude Platform on AWS, Claude Models on Google Cloud (Anthropic managed), and Microsoft Foundry (hosted on Anthropic). Claude Haiku 4.5 accepts `code_execution_20260120` and later tool versions but does not support programmatic tool calling.